**Best-effort mirroring in the Claude Agent SDK**

A `SessionStore` is an adapter that lets the Claude Agent SDK, in TypeScript or Python, mirror session transcripts to a backend such as an object store, a key-value store, or a database. The Claude Code subprocess writes transcript entries to local disk first, and the SDK then forwards them in batches to the adapter's `append()` method. These mirror writes are best-effort, and the SDK handles a failure according to how the call failed.

When `append()` rejects, the SDK waits for a short backoff and sends the batch again, up to two more times. A batch therefore gets three attempts at most. When `append()` times out, the SDK does not retry, because the original call may still land.

Retries have a side effect that the adapter must handle: a retried batch can carry entries that already reached the backend. An `append()` implementation should deduplicate by `entry.uuid`. Entries that have no `uuid` should all be kept.

If a batch still fails after its attempts, the SDK does four things. It logs the error, emits a `{ type: "system", subtype: "mirror_error" }` message into the iterator, drops the batch, and continues the query. The agent keeps working through a store outage because the local write has already happened.

Since the query continues, an application should watch for `mirror_error` messages to detect that the store has lost data. The loss is most serious on a run resumed from the store. Such a run deletes its local copy when it ends, so a dropped batch has no surviving copy after that point.